Before a model is trained on datasets from different technologies, they have to be merged into one object with a shared gene set. One procedure writes each dataset's system name into `adata.obs[system_key]`, joins the datasets through `sc.concat`, drops every gene not present in all of them, and stores a copy of the counts in `adata.layers["counts"]`. Highly variable genes are chosen next with `flavor="seurat_v3"`, `batch_key=system_key` and `layer="counts"`. These are the preparation steps of `integrate_cross_system`, the pipeline function in the sysVI reference of the scvi-tools skill (bio-research plugin, `anthropics/knowledge-work-plugins`).